After matching the month's records, a bookkeeper at a dental group is left with fourteen unmatched lines. Her reviewer asks which ones will sort themselves out, which need a fix in the books, and which are a mystery.

The reconciliation skill in Anthropic's finance plugin, in the anthropics/knowledge-work-plugins repository, sorts reconciling items, the differences between two records, into three categories that answer that question. Category 1, Timing Differences, holds items that exist because of normal processing timing and will clear without action. Category 2, Adjustments Required, holds items that need a journal entry to correct. Category 3, Requires Investigation, holds items that cannot be immediately explained. An uncleared check belongs in Category 1, an unrecorded bank fee in Category 2, and a variance with no obvious cause in Category 3. Labelling each of her fourteen lines this way tells the reviewer what action, if any, each needs.